**Troubleshooting: leftover 2024 settings in a Claude API integration**

*Symptom: the code sends a header for longer outputs, and nobody remembers why.*

```
anthropic-beta: max-tokens-3-5-sonnet-2024-07-15
```

This header dates from July 15, 2024, when it enabled a beta that let Claude Sonnet 3.5 generate outputs up to 8,192 tokens long. The beta ended on August 19, 2024. From that date, 8,192-token outputs on Claude Sonnet 3.5 no longer required the header.

*Symptom: a configuration still names a Claude 1 or Claude Instant model.*

Those models are retired. Anthropic announced the deprecation of the Claude 1 models on September 4, 2024, and then retired both the Claude 1 and Instant models on November 6, 2024. The configuration needs a different model.

*Symptom: internal notes call prompt caching a beta.*

The notes were accurate from August 14, 2024, when prompt caching (storing and reusing prompts to lower latency by up to 80 percent and costs by up to 90 percent) launched in beta. On December 17, 2024, it became available in the Claude API with no beta header.

*Symptom: the SDK is being used in a browser without the browser option.*

Check the SDK instantiation for `dangerouslyAllowBrowser: true`. The API has supported browser use by sending CORS headers since August 22, 2024, and that setting enables the feature.